A cover-letter tool on Claude Sonnet 5.6 has a "try again" button that resends the stored history. Normal turns succeed, yet the button produces a 400 error. The resent list ends with the previous draft:

```json
[
  {"role": "user", "content": "Draft a letter for a barista job."},
  {"role": "assistant", "content": "Dear hiring manager,"}
]
```

In the Claude Messages API, an `assistant` message placed last in `messages` is a prefill, text that Claude is asked to continue. The same message anywhere else in the list isn't a prefill. Only Claude 4.5 and earlier models accept one, provided they aren't retired on the platform in use. All other models, Claude Sonnet 5.6 included, return a 400 error, listed as "Prefill not supported" on the Claude API errors page. The button should end `messages` with a `user` message such as "Write another version."